# MCP servers in Claude Code

Claude Code ships with a built-in set of tools, and the Model Context Protocol (MCP) is how it reaches past that set. Through MCP, Claude Code can search an issue tracker, run a query against a database, or drive a web browser. An MCP server supplies these extra tools. A server takes one of two forms: a program running on your own machine, or a hosted service.

The Claude Code CLI is one place to add servers. The desktop app, VS Code, and the web are among the other surfaces that accept them.

With the CLI, the procedure is the same for every server:

1. Register the server with `claude mcp add`.
2. Confirm the connection with `claude mcp list`.
3. Use the server in a session.
4. Optionally clean up with `claude mcp remove`.

Certain servers insert one more step, such as signing in through a browser.

A good server for learning this sequence is the Claude Code documentation MCP server at `https://code.claude.com/docs/mcp`. It is hosted, it provides full-text search across the Claude Code docs, and it asks for neither authentication nor special configuration.

Connecting a server has a cost. The tool names and server instructions of each connected server load into every session, where they occupy part of Claude's context window. Removing a server that has fallen out of use keeps that space free.